**Diagnosing a PayPal integration problem with Claude**

When a PayPal integration has issues, the PayPal plugin for Claude offers a diagnosis in two stages. First comes a scan of the developer's codebase, environment and API usage patterns. Targeted fixes are then offered. This work is done by one slash command in the plugin, which is the PayPal development plugin listed in the Claude plugin marketplace on claude.com, and the command's name is `/doctor`.